**Graceful degradation in marketplace commands**

Graceful degradation, as the command-development skill's marketplace-considerations reference (plugin-dev plugin) shows it, means that a Claude Code slash command detects which tools are installed and adapts its behavior. The example builds a `FEATURES` string:

```bash
FEATURES=""

if command -v gh > /dev/null; then
  FEATURES="$FEATURES github"
fi

if command -v docker > /dev/null; then
  FEATURES="$FEATURES docker"
fi
```

It then tests the string with `echo "$FEATURES" | grep -q "github"`. When the GitHub CLI is absent, the command keeps going with reduced functionality, prints a warning and suggests installing `gh` for full features.